After brainstorming five experiments with Claude, a plant biologist types, "Of the experiments we brainstormed, which is the best to start with?" Claude names one, and he is tempted to order reagents right away. The Claude Academy course AI Fluency for Scientists (beta) uses this exact prompt to make a point about direct questions. The pick is the likeliest answer, in the same way that an AI asked for a random number between 1 and 10 often says 7. It also rests on assumptions he cannot see yet. The course's next step is to stay in the same chat and ask for a model of the decision that he can check and edit.